**Is there a custom signature scheme I have to implement for Anthropic's organization webhooks, or can I pull in an existing library?**

Use an existing library. Organization webhooks, a beta feature of the Claude API that sends events about your organization to a URL you register, follow the Standard Webhooks specification, so any Standard Webhooks library can check them. Three headers come with every delivery:

- `webhook-id`
- `webhook-timestamp`
- `webhook-signature`

Give the library your endpoint's signing secret, the `whsec_`-prefixed value that is returned only when you create the endpoint or replace its secret. Run the verification before your code trusts the event or acts on it.